**Some of my hooks take a while. Can a TypeScript Agent SDK app see when a hook starts and what it's printing as it runs?**

Two system messages cover that. `SDKHookStartedMessage` (`subtype: "hook_started"`) is emitted when a hook begins executing. `SDKHookProgressMessage` (`subtype: "hook_progress"`) is emitted while the hook is running. Both have `type: "system"` and identify the hook with `hook_id`, `hook_name` and `hook_event`. The progress message additionally carries three strings: `stdout`, `stderr` and `output`.

```typescript
if (message.type === "system") {
  if (message.subtype === "hook_started") {
    console.log("started", message.hook_name, message.hook_event);
  } else if (message.subtype === "hook_progress") {
    console.log(message.hook_id, message.stdout, message.stderr);
  }
}
```